**The `"defer"` decision for `PreToolUse` hooks**

`"defer"` is a permission decision that `PreToolUse` hooks in Claude Code can give as of version 2.1.89. It lets a headless session pause at a tool call. The session can later be resumed with the flags below, at which point the hook re-evaluates the call:

```
-p --resume
```